A cron job at an audiobook producer wakes every ten minutes to see whether a new sound editor has joined Claude, only so that it can add them to the "Editors" team afterward. The developer would like to retire it.

The Admin API lets the invitation carry the team. For a Claude Enterprise organization, `POST /v1/organizations/invites` takes an optional `rbac_group_ids` field, a list of group IDs that start with `rbac_group_`. The listed groups are assigned when the person accepts. In the Python SDK:

```python
client = anthropic.Anthropic()

invite = client.organization.invites.create(
    email="newhire@example.com",
    role="user",
    rbac_group_ids=["rbac_group_01UvWxYzAbCdEfGhIjKlMn"],
)
```

Joining a group can grant the permissions of the roles attached to it. For that reason, a non-empty list requires the Enterprise Admin API key to hold `write:rbac_groups` on top of `write:members`, even when `role` is `user`.